**Q: My integration suite takes about twelve minutes. Does that affect prompt caching when Claude Opus 5.6 runs it as a tool call?**

It can. The prompt cache has a default duration of 5 minutes, so a twelve-minute run outlasts it and the cache can expire while the suite is still going. Claude Opus 5.6 can also be more inclined to launch long commands or tests, so you may hit this more often. When commands take longer than the 5-minute default, switch to the 1-hour cache duration on the Claude API. Writing to the 1-hour cache costs more, so confirm that it suits your workload.